**Questions before a coding-tool pilot: what the Claude Code Analytics API can contribute**

An engineering director plans to trial Claude Code next to Copilot and Cursor and asks a platform engineer what can be measured.

*Can Claude Code be compared with the other tools?*
Yes. The Claude Code Analytics API returns daily aggregated metrics such as sessions, lines of code added and removed, commits and pull requests. These can be exported and set beside figures for other AI coding tools such as Copilot and Cursor.

*Is there a number for how often developers keep a proposal?*
It can be computed. Each tool type (Edit, MultiEdit, Write, NotebookEdit) has an `accepted` and a `rejected` count, and the rate is `accepted / (accepted + rejected)`. An Edit tool showing 45 accepted and 5 rejected scores 90 percent.

*Several pilot members sign in with Max. Will they appear?*
No. A person who signs in to Claude Code with a Claude subscription plan, such as Pro, Max, Team or Enterprise, has that usage attributed to their claude.ai organization. The Claude Code Analytics API leaves it out.

*How can those members be measured?*
For the Max users, the answer is OpenTelemetry export, which works on any plan. The other two options have plan limits: the Analytics dashboard in claude.ai is offered on Team and Enterprise plans, and the Claude Enterprise Analytics API serves Claude Enterprise organizations only.

*One group works through Claude Platform on AWS. Is it covered?*
It is not, since the API tracks only Claude Code usage on the Claude API. On Claude Platform on AWS, Claude Code usage is shown on the **Usage** page in the Claude Console.